**Per-agent OAuth tokens in a self-hosted deployment**

In self-hosted Claude Managed Agents, agents sometimes need MCP servers that sit behind an authorization server. One way in is a token that you supply. The alternative is to have your server obtain an OAuth access token agent by agent, which then opens those MCP servers to the agents. This alternative is called workload authorization grants, a beta feature within agent identity.